When a Model Context Protocol (MCP) client and server share a single machine, the client can start the server itself, as a subprocess, and talk to it over standard input and output streams. That setup is called the stdio transport. It cannot connect a client on one computer to a server on another.